An owner who wants a Telegram bot's access rules fixed at the state they had when the server booted can get that from the Telegram plugin for Claude Code, at a cost. Approving new senders by pairing code depends on writes at runtime, so pairing cannot be used while the config is pinned. The setting that pins the config to the on-disk copy from boot is static mode, turned on with `TELEGRAM_ACCESS_MODE=static`.